A Claude Managed Agents session that needs MCP credentials or secrets gets them from vaults. Vaults provide MCP credentials that refresh automatically, as well as secrets of the `environment_variable` kind, whose values are substituted at egress. Each vault has an ID matching the pattern `vlt_*`. To make vaults available, list those IDs when creating the session, in the optional array named `vault_ids`.